**Q: In a streamed Claude response on Vertex AI, I assumed MessageDelta was another chunk of text because it has "delta" in the name. And why are there several events at the end?**

MessageDelta is not where the generated text comes from; text chunks arrive in ContentBlockDelta events. The three closing events of a Claude stream each report something different. ContentBlockStop means that the current content block, a unit containing text, tool use, or other content, has been completed. MessageDelta means that the current message is complete. MessageStop marks the end of information about the current message. They arrive in that order after the repeated ContentBlockDelta events, closing first the block and then the message.